# Questions about returning to a stopped Claude Code background session

These answers concern background sessions in Claude Code, the terminal-free conversations listed in agent view (`claude agents`, research preview). The supervisor is the process that hosts them and can stop and restart a session's process.

**I named my session. Is the name gone after the supervisor restarts it?**
No. A name set with `/rename` or `Ctrl+R` is kept across that restart, and `claude --resume <name>` continues to reach the session.

**Why doesn't `claude attach` open it by name?**
Check two things. Passing a name to `claude attach` or `claude logs` requires Claude Code v2.1.290 or later. Also, `claude attach` opens a session by name only while the session's process is running. For a stopped session, pass its short ID, which restarts it.

**Do I have to type the full name?**
Part of it is enough for `claude attach` and `claude logs`:

```bash
claude logs "auth refactor"
```

**I stashed a half-written prompt before leaving. Can I recover it?**
Yes. A prompt stashed with `Ctrl+S` while you were attached stays with the session through a stop or restart. Open the session again and press `Ctrl+S` to restore it.

**The text came back, but the log excerpt I pasted into it didn't. Why?**
Pasted content in the stash doesn't survive the restart, so paste it again.

**How can I see what the supervisor itself is doing?**

```bash
claude daemon status
claude daemon logs
```

The first command reports the supervisor's state, version, socket directory and worker count. The second follows its log file, `~/.claude/daemon.log`, showing new lines as they arrive until you end it with `Ctrl+C`.